A scientist choosing a project faces two separate questions: how likely the work is to succeed, and how much impact it will have if it does. The bio-research plugin in anthropics/knowledge-work-plugins treats likelihood of success as the X-axis, handled by Skill 2, and impact if successful as the Y-axis. Guidance on that second question, including how a project should be evaluated and what success means, lives in the scientific-problem-selection skill at `references/03-optimization-function.md`, titled "SKILL 3: Optimization Function Selection".